Before writing any integration code, Devon, a systems administrator at a university press, wants to see from his terminal what Anthropic returns about one file attached to a Claude chat. He has the file's ID and a Compliance API key.

A single curl request to the Get file metadata endpoint of the Claude Compliance API does it. He sets `CLAUDE_FILE_ID` to the tagged file ID (it looks like `claude_file_abc123`) and `ANTHROPIC_COMPLIANCE_API_KEY` to his key, then runs:

```bash
curl https://api.anthropic.com/v1/compliance/apps/chats/files/$CLAUDE_FILE_ID \
    -H 'anthropic-version: 2026-10-21' \
    -H "Authorization: Bearer $ANTHROPIC_COMPLIANCE_API_KEY"
```

A 200 response is JSON describing the file, with values such as `"filename": "quarterly_report.pdf"` and `"size_bytes": 1048576`. The file content is not included; downloading the bytes is done with the sibling `/content` endpoint.